Claude Sonnet 3.5 launched on three platforms on June 20, 2024: the Claude API, Amazon Bedrock, and Vertex AI. Anthropic described it at the time as its most intelligent model yet. An upgraded Claude Sonnet 3.5 followed on October 22, 2024, when it became available on the Claude API.